# Questions and answers: moving a Claude Code setup into the Agent SDK

**Do I need to configure anything for a Claude Agent SDK agent to see my Claude Code files?**

No. With `settingSources` (TypeScript) or `setting_sources` (Python) left out, the SDK behaves as if you had passed `["user", "project", "local"]`. `query()` then reads the same filesystem settings as the Claude Code CLI, namely user, project, and local settings, CLAUDE.md files, and `.claude/` skills, agents, and commands.

**What is the SDK counterpart of the `--add-dir` flag?**

The `additionalDirectories` or `add_dirs` option. The SDK hands each directory in it to Claude Code as `--add-dir`. When the `"project"` source is active, three folders from each added directory load: `.claude/skills/`, `.claude/commands/`, and `.claude/agents/`.

**I narrowed the list to `["project"]` and my MCP servers from `~/.claude.json` vanished. Why?**

The global `~/.claude.json` config is still being read, as it is with every `settingSources` value. Its MCP servers are the part that depends on the list. Include `"user"` to load user-scope servers and `"local"` to load local-scope servers.

**Can I point the SDK at a different global config location?**

Yes. Set `CLAUDE_CONFIG_DIR` in `env` to relocate it.

**Why does my agent never save new memories?**

Auto memory, stored at `~/.claude/projects/<project>/memory/`, has no dedicated memory tool. The agent creates and updates memories there with the ordinary `Write` and `Edit` tools, so saving depends on those tools being enabled. Check also that auto memory has not been disabled by `autoMemoryEnabled: false` in settings or `CLAUDE_CODE_DISABLE_AUTO_MEMORY=1` in `env`.